`filter[]` scopes the results of the Claude API's `GET /v1/organizations/analytics/connectors` (Get Connector Usage; Claude Enterprise plan, `read:analytics` scope). Each entry has the form `dimension:value`, such as `filter[]=rbac_group_id:{id}`. Entries repeated within one dimension combine as OR, and entries across dimensions combine as AND, up to 100 entries. The supported dimensions are `connector_name`, `product`, `rbac_group_id` and `user_id`, the last taking a tagged `user_...` id as emitted in responses. Any unsupported dimension returns 400.

```
GET /v1/organizations/analytics/connectors?date=2026-06-10&filter[]=rbac_group_id:{id}
```